With a memo due, a student is tempted to copy a code citation from her research roadmap straight into the draft.

The roadmap from the `research-start` skill, part of the legal-clinic plugin in Anthropic's anthropics/claude-for-legal repository, warns against that. For statutory starting points, the skill tells Claude to list statutes that are likely relevant and to state explicitly that they are likely, not confirmed. Its example list is headed "Likely relevant statutes" and marked "UNVERIFIED — confirm currency and applicability." The entries include a state Landlord-Tenant Act and a local housing code, and the list ends with this tag:

```
[VERIFY each citation is current and correct — codes get renumbered]
```

Because codes get renumbered, a citation may no longer be right, so she has to check each one herself before using it.